**Which button runs a tool in the MCP Inspector**

After choosing a tool and filling in its parameters in the MCP Inspector, the Python MCP SDK's test interface for Model Context Protocol (MCP) servers, a developer clicks one button to run it and see the results. The label depends on the inspector's version. Version 1 named it "Run Tool", while version 2, now launched by `mcp dev`, names it "Execute Tool".